`anthropic.request` is how the Anthropic Ruby SDK calls an undocumented endpoint. Here `anthropic` is an `Anthropic::Client`. The caller supplies `method:`, `path:`, `query:`, `headers:` and `body:`, and the call keeps the client's authentication, retries and similar benefits.

```ruby
anthropic = Anthropic::Client.new
response = anthropic.request(
  method: :post,
  path: '/undocumented/endpoint',
  query: {"dog": "woof"},
  headers: {"useful-header": "interesting-value"},
  body: {"hello": "world"}
)
```